Halfway through an afternoon of debugging in Claude Code, a mobile developer named Wen sends a message that gets flagged, and her session moves to a different model. An hour later she can't remember whether she is still on that other model. Separately, messages from her other sessions keep being held with a prompt for her to answer.

Claude Code 2.1.332 addressed both situations. It added a footer line that stays on screen while a flagged message has the session on a different model. The line remains until she picks a model herself with this command:

```
/model
```

The same release added an "Always deliver" choice to the prompt for held messages from other sessions. Wen can select it the next time that prompt appears.